The Claude Enterprise security center, which compares an organization's Claude settings with Anthropic's recommended configuration, tracks change in two ways. Its trends over time show how the organization's results have moved. Its markers for new and recently changed items appear on controls that were recently added and on controls whose value recently changed.